Scheduling a three-day conference takes an agent dozens of turns, and its cache reads on the Claude API collapse at seemingly random moments. The model never changes, and neither do `effort` or `thinking`, so the obvious suspects are cleared.

Several quieter things also break the prompt cache mid-task, and an audit should check each one:

- Dynamic content above a breakpoint (a `cache_control` marker), such as a live count of free rooms.
- A structured-output format that is set or changed partway, for example when the agent begins emitting the final timetable.
- A switch of `speed`.
- A task budget changed mid-task.
- Context editing, where every pass breaks the cache.

Line up the turns that missed with these events. After fixing one, confirm from usage that `cache_read_input_tokens` again dominates `input_tokens` on the warmed-up loop.